Letting a participant pick a different camera, microphone or speaker in a Zoom Video SDK for Web app means calling `switchCamera(deviceId)`, `switchMicrophone(deviceId)` or `switchSpeaker(deviceId)` on the media stream. That same stream, returned by `client.getMediaStream()`, tells the app what is currently selected through `getActiveCamera()`, `getActiveMicrophone()` and `getActiveSpeaker()`. The list of choices comes from `await ZoomVideo.getDevices()`, according to the Zoom plugin for Claude.

```javascript
const stream = client.getMediaStream();
const activeMic = stream.getActiveMicrophone();

const devices = await ZoomVideo.getDevices();
console.log('Microphones:', devices.microphones);
// devices.cameras and devices.speakers hold the other lists

await stream.switchMicrophone(deviceId);
```